An instructional coach keeps seeing lesson plans whose only check on learning is that the teacher will walk around the room. The `k12-lesson-differentiation` skill in anthropics/k12-teacher-skills rejects that in the Formative Check section of its ELA plan, which has two required elements. The first is a mid-lesson checkpoint during reading or writing work time that names a specific trigger or artifact, such as collecting two student samples after the annotation task and re-modeling if neither identifies the central idea. "Circulate and observe" does not pass. The second is an exit ticket with explicit sort criteria for that lesson. In the skill's example, Got it means naming the central idea and citing two pieces of text evidence, Almost there includes citing only one piece, and Needs re-teaching means the student cannot name the central idea independently. Generic bucket labels do not pass.